A stripped-down build machine for a port authority's vessel-notice summarizer has `curl` and network access but no pip. The engineer working on it needs to see which releases of the Python client for Claude are published before writing a pin.

PyPI, the Python package index, answers over plain HTTP with JSON:

```bash
curl -s https://pypi.org/pypi/anthropic/json
```

The keys of `releases` in the response are the versions of the `anthropic` package. This is the alternative to `pip index versions anthropic` and serves the same check.

For an upgrade of the `anthropic` Python SDK from 0.x to 1.x, the engineer scans those keys for the newest 1.x and uses it. Finding no key in the 1.x range means stopping and reporting that, not writing a requirement that cannot be installed.